The Claude Plugins API, which includes the Create Plugin Version endpoint (`POST /v1/organizations/plugins/{plugin_id}/versions`) for uploading a new version of an organization-owned Plugin, is available to Claude Enterprise organizations only. Two kinds of organization are explicitly excluded: Claude Platform organizations, also called Claude Console organizations, and organizations that have HIPAA readiness enabled.